A platform engineer already runs a small web service for her team's automation. She wants Claude Code to contact that service directly when something happens in a session, and she would rather not maintain a shell script whose only job is to relay the message.

Claude Code 2.1.63 added HTTP hooks for this case. Claude Code fires hooks on events in a session, and an HTTP hook can POST JSON to a URL and receive JSON instead of running a shell command. Her service takes the JSON request at its URL and answers in JSON, so the relay script is unnecessary.

The same release added two bundled slash commands, which come with Claude Code itself:

```
/simplify
/batch
```

Both commands and HTTP hooks arrived together in version 2.1.63.